**Writing our runbook for an Amazon S3 outage with Enterprise Frontier Safeguards. How long before Anthropic deletes data it couldn't write?**

The deadline depends on your platform. For an Amazon S3 bucket used as customer-owned storage in Enterprise Frontier Safeguards (beta), Anthropic deletes Sealed Safety Data that never reached the bucket about 72 hours after the request on Claude Platform. On any other platform, such as Claude Platform on AWS, deletion can come as early as about a day after the request.

Sealed Safety Data here means prompts, responses, and model reasoning encrypted in Anthropic's format. Both times count from the request, not from when you spot the problem, so have the runbook notify your Anthropic account team right away.